**"Skipping claude-code-sdk as it is not installed"**

A developer who sees `WARNING: Skipping claude-code-sdk as it is not installed.` in the terminal has not hit a problem. pip is reporting that the old Claude Code SDK package was not present, so it had nothing to remove. It is fine to proceed and install `claude-agent-sdk`. The message comes from the command that opens a Python migration to the Claude Agent SDK:

```bash
pip uninstall -y claude-code-sdk
```